**Q: I assumed JSON-RPC traffic in MCP is symmetric, so my client has code for writing responses to the server's stdin. Is that needed?**

A: Not for specification version 2026-07-28 of the Model Context Protocol (MCP), where the stdio transport forbids it. A client sends two kinds of messages to the server's `stdin`: JSON-RPC requests and JSON-RPC notifications, one message per line. It MUST NOT write JSON-RPC responses. This lines up with the rule for the opposite direction, which says that the server MUST NOT write JSON-RPC requests to `stdout`, so a conforming server never sends the client a request to respond to.